A veterinary clinic uses an agent, built on Claude Managed Agents (beta), to send appointment reminders through each vet's calendar account. When a vet's login stops renewing, the backend always does the same thing: it disables reminders and opens a support ticket. Some of those tickets turn out to be brief outages, while others need the vet to sign in again.

The vet's login is an `mcp_oauth` credential stored in a vault, which is the collection of credentials tied to one end user. After a failed refresh, the `mcp_oauth_validate` operation diagnoses the cause. The right handling depends on the type of error, so the backend should run this check before choosing a response. The REST call takes the vault ID and the credential ID in its path:

```
POST /v1/vaults/{vault_id}/credentials/{credential_id}/mcp_oauth_validate
```

Managed Agents requests require the beta header `managed-agents-2026-04-01`.